**Can I see month-to-date Video SDK usage from the Zoom plugin's webhook sample?**

Yes. The webhook sample in the Zoom plugin's minutes-calculation guide (anthropics/knowledge-work-plugins) exposes a `GET /usage/current-month` endpoint. It keeps only the usage records for sessions that started on or after the first day of the current month:

```javascript
const now = new Date();
const startOfMonth = new Date(now.getFullYear(), now.getMonth(), 1);

const monthlyRecords = usageRecords.filter(r => 
  new Date(r.startTime) >= startOfMonth
);
```

The JSON response contains `period`, `totalSessions`, `totalParticipantMinutes` and `records`. Participant-minutes are the Video SDK billing unit, the sum of each participant's session duration. Records are written to `usageRecords` when a `session.ended` event arrives.